**Removing bypass permissions mode from Code sessions**

Bypass permissions mode can be taken away from Code sessions in Claude Desktop on 3P (third-party) in two ways. One is to set `permissions.disableBypassPermissionsMode` to `"disable"` in a Claude Code managed-settings file deployed separately. The other lives in the app's own configuration and does not depend on managed-settings precedence: the mode is no longer offered, and any session asking for it begins in a stricter permission mode. That Desktop key is `disableBypassPermissionsMode`, available with Claude Desktop 1.46388.1 or later.